`How Claude participates` is a per-channel choice in Claude Tag, the product that has Claude work in a team's Slack channels. It appears on each channel's `Configure` page and sets whether Claude Tag is ambient or mention-only in that channel. Written instructions are the other control over behavior, shaping how Claude Tag acts alongside this choice.